**Entendre plugin for Claude: it lists just three tools, right?**

Right. The Entendre listing in the Claude marketplace names exactly three under its Tools heading:

- `list_directory`
- `read_file`
- `execute_code`

None of these names refers to an accounting task, even though the listing describes accounting capabilities such as querying transactions, creating journal entries and generating reports once Claude is connected to Entendre's Unified API. So if you were expecting a separately named tool for balances or journal entries, the listing does not show one: the named set is `list_directory`, `read_file` and `execute_code`.